**When an MCP client fails to supply its filesystem locations**

A server that has sent an `InputRequiredResult` in Model Context Protocol (MCP) version `2026-07-28` is not left waiting for the client to answer. As a result, a client that hits an error while trying to provide its list of relevant directories and files has no need to resend the original call just to report the failure. This is the error-handling rule for `roots/list`, the request belonging to the Roots feature that is deprecated as of `2026-07-28`.